Wen, a medicinal chemist, needs to look up molecules with known biological activity before choosing a starting series. He has used several compound resources over the years and wants to know which one arrives with Anthropic's Bio-Research plugin.

ChEMBL is the included server. It is a database of bioactive drug-like compounds, and it fills the plugin's Chemical database category. Files in the plugin, which sits in the `anthropics/knowledge-work-plugins` repository, refer to this category as `~~chemical database`, a placeholder for whatever tool the user connects there.

Two more names appear in the plugin's `CONNECTORS.md` as other options: PubChem and DrugBank. They are alternatives and are not included servers. Wen is free to choose one, since the plugin's workflows are written around the category and any MCP server, the kind of integration the plugin connects through, works in it.